"Stream-first" names an ordering habit for Claude Managed Agents sessions: the event stream is opened, and only then is the `user.message` sent. The reason is that a stream delivers only events that occur after it opens. Reversing the order leaves a gap in which events can happen unseen by that stream. With the Ruby SDK's beta namespace, `stream_events` therefore comes before `send_`.

```ruby
stream = client.beta.sessions.events.stream_events(session.id)

client.beta.sessions.events.send_(
  session.id,
  events: [{
    type: "user.message",
    content: [{type: "text", text: "Summarize the repo README"}]
  }]
)
```